The reason "above your cost limit", attached to a "not tried" lever in the options table of a measured Claude API latency search, requires extra detail. The entry gives the lever's price. If the cost limit per task is the default one and the user never named a limit, the entry also says that no extra cost was agreed. That limit is separate from the budget for measuring, and a lever skipped for lack of measuring budget has its own reason, "out of budget".